**Q: What changes in /comp-analysis if our HR system is connected?**

The /comp-analysis skill in Anthropic's HR plugin refers to that connector by the placeholder `~~HRIS`, where HRIS means a human resources information system. If it is connected, the skill has Claude pull current employee compensation data for band analysis and identify outliers and retention risks automatically. This is a different connector from `~~compensation data`, which supplies verified market benchmarks. The HRIS connection supplies data about your own employees. Without it, the way to give the skill your own data is to upload a CSV or paste your comp bands. The plugin is in anthropics/knowledge-work-plugins.